**Editing one Claude Tag domain entry into a copy of another**

Consider a Bundle with two domain entries, A and B, each allowing or blocking hosts. An update through the Claude Tag API (beta, Claude Enterprise only) gives A the same `match` and `action` as B. The API refuses it, so A keeps its earlier behavior and both entries remain. When B covers what A was meant to become and replaces it, delete A. The refusal has status `409`, puts B's ID in `error.details.domain_id`, and carries the code `domain_already_exists`.